**Sizing a storage column for Claude Enterprise plugin descriptions**

A column capped at 500 characters can be too small for plugin descriptions read from the Plugins API. That number is what an uploaded manifest allows, but the API sometimes returns a skill's full description in place of the manifest's, and that text can be longer. Comparing it with `.claude-plugin/plugin.json` from a downloaded archive may show a difference too. The value in question is the plugin object's `description`.